"Recommend, never award" is the rule for step 13 of the supplier-quote-request skill in the Claude for Manufacturing plugin, published in the GitHub repository anthropics/claude-plugins-official. It instructs Claude to recommend one supplier bid for each quantity break (an order quantity that suppliers were asked to price), or a single bid overall. The recommendation comes with its reasons and with what argues against it. The decision itself stays with the buyer.